An Agent Skill from an untrusted or unknown source calls for extreme caution and a thorough audit before Claude uses it. A Skill bundles instructions and resources, and the review covers all of them: `SKILL.md`, scripts, images and any other files. Reviewers look for unexpected network calls, unusual file access patterns and operations that don't fit the stated purpose. Treat adding a Skill like installing software, and be especially careful with production systems that reach sensitive data or critical operations.